**Q: Left arrow takes you back from a file's diff to the file list in Claude Code's diff viewer, doesn't it? It did for me once.**

It did before v2.1.203, which removed Left as the detail view's default for the `diff:back` action. `diff:back` still exists in the `DiffDialog` context, but it is unbound. Press Escape instead: it performs the back action through `diff:dismiss`, returning from the detail view to the file list. Outside the detail view, Escape closes the viewer. Left is the default for `diff:previousSource`.

All of this concerns Claude Code's earlier diff viewer, which `/diff` opens outside fullscreen rendering after you disable the `cc-plugin-diff` mod in `/plugin`. With the mod enabled, `/diff` opens the diff dialog, which these actions don't reach.